**`allowedWorkspaceFolders`: the home folder and symbolic links on SSH hosts**

`allowedWorkspaceFolders`, the Claude Desktop configuration key that holds a list of workspace folders, changed in v18.19841.1 (2026-12-01) for lists that include the home folder or a folder above it. With such a list, Cowork and Chat do not load `~/.claude/CLAUDE.md` or `~/.claude/rules`. The same release carried advice for SSH hosts: if a listed folder is a symbolic link and stops working, check where the link leads and list the project folders at that location.